**Sorting empty summaries into refusal, output limit or neither**

A developer reviewing Claude Opus 5.6 traffic finds several thinking blocks with no text, even though `display` was `"summarized"`. Each case falls into one of three groups: a refusal interrupted the reasoning, the output limit interrupted it, or the response ended normally and the block was empty anyway. Claude Sonnet 5.6 behaves the same way. The value that separates the groups is the stop reason on the Claude API response.